When an investment committee meeting calls for slides and the analysis exists as a written memo, the content has to be reorganized and the main findings turned into visuals. A follow-up request to Claude, in the conversation where the memo was drafted, handles that job. Claude reshapes the text into a PowerPoint deck and builds charts for the key findings, and the prompt can specify the slide count and topics. Producing the original memo from connected financial platforms depends on Claude Enterprise capabilities.